**Timeline: Herogen at Delivery Hero, from one pull request to a 2026 target**

Herogen is Delivery Hero's autonomous software delivery agent, built with Claude Opus 4.5 as its primary coding model. It takes tasks assigned through Jira, writes and tests code, and submits a pull request (a proposed code change for review). The dates and plans below come from the Claude customer story on Delivery Hero.

- **Q4 2025.** The team shipped an MVP with a single merged pull request.
- **Q1 2026.** The original goal of 100 merged pull requests was met before Herogen went GA in February. The quarter ended at 18 times that goal.
- **At the time of the story.** Herogen handled more than 100 merged pull requests per day, about 9% of all PRs. Rodrigue Schäfer, Vice President of Platform, was set to expand the Herogen team and to raise its year-end ambitions significantly.
- **Planned next.** Three items were on the roadmap: coordinating changes across multiple connected services, a Slack integration for handoffs to humans, and a way for engineers to call Herogen into existing pull requests.
- **Target for 2026.** "Every fifth pull request that's merged, we want that to be done by Herogen in 2026," Schäfer said. He added: "It's a very ambitious target, but we're betting on the improvement in LLMs, especially in Claude, to help us with that."

A separate goal, stated without a date, concerned reach among staff rather than share of pull requests. Delivery Hero aimed to deploy Claude to approximately 50% of its engineers, who number over 4,000.